Writing the deployment checklist for a bicycle-repair knowledge base, a developer can't remember which AWS restriction belongs where. The product has Claude Sonnet 5 write long workshop walkthroughs and finish them in follow-up requests, on both Amazon Bedrock and Amazon Bedrock (bedrock-runtime).

Those follow-up requests use Resumable Messages, the beta (`resumption-2026-10-08`) in which the API pauses a long turn and returns a resumption token so that a later request can continue it. Claude Sonnet 5 has the feature on both options, and two restrictions exist with different reach.

The AWS GovCloud exclusion covers both: neither Amazon Bedrock nor bedrock-runtime offers Resumable Messages there. The InvokeModel rule is attached to bedrock-runtime, where the feature works through InvokeModel only and not through Converse. The checklist therefore gets one line for Amazon Bedrock and two for bedrock-runtime.